A warehouse restocking agent built on Claude Haiku 4.5 checks shelf counts, then supplier prices, then drafts an order. Its developer worries that each tool answer, which goes back to the Claude API as a user message, will wipe the reasoning Claude did before the call. She plans to copy that reasoning into a notes field as a safeguard.

She can skip the notes field for that loop. Claude Haiku 4.5 by default keeps thinking blocks, which hold its reasoning, for the turn in progress, and a user message carrying a `tool_result` continues that turn. She sends the thinking blocks back with the history, and they stay in context, billed as input.

Stripping is triggered by a different kind of message: a user message that isn't a tool result. When the manager types "Now do aisle nine," the earlier thinking blocks are removed.